A data engineer wants his Claude Code panel to list several lines, one under another, each with its own look. His drawing code returns a single element, and he is unsure how to get more than one on screen.

In a Claude Code mod, `Box` is the element that arranges other elements. He nests the lines in its `children` array and sets `flexDirection: 'column'`, which stacks them one per line. In JavaScript:

```javascript
Box({
  flexDirection: 'column',
  children: [
    Text({ children: ['Plain text'] }),
    Text({ bold: true, children: ['bold'] }),
  ],
})
```

The `Box` goes after the `return` keyword in the mod's `ui.render` handler, where both `Box` and `Text` come from `$.ui.resolve(e)`. The pane then shows `Plain text` on the first line and `bold`, in bold, on the second. Each extra `Text` in the array adds a line.